**Turning the dial both ways: tool call counts in the Claude API**

When a Claude API request includes tools, the response can contain more than one `tool_use` block, each of them a request from Claude to run one tool. This is parallel tool use. It is the starting behavior, with no setting to switch on, and Claude 4 and later models issue parallel calls whenever a request benefits from multiple tools.

A developer can move away from that default in either direction, and the two directions work by different means.

*Toward more calls, by prompting.* On all Claude models, targeted wording raises the likelihood that several calls arrive together. The wording can live in the system prompt or in specific user messages. Prompting shifts a probability and sets no fixed count.

*Toward fewer calls, by a request field.* Setting `disable_parallel_tool_use: true` inside the `tool_choice` object turns parallel tool use off. What results depends on the `type` in that same object:

- With `auto`, the default type, a response holds zero or one tool call. Claude does not call a second tool in that response, and it may skip tools altogether and reply in plain text.
- With `any` or `tool`, a response holds exactly one tool call. These two types force tool use, and a model without forced tool use rejects them with a 400 error.

Consider the question "What is the weather in San Francisco and New York?" sent with a `get_weather` tool. Under the default, a Claude 4 or later model can ask for both cities in one response. With the flag set and type `auto`, the response carries a single lookup or none. With the flag set and type `any` on Claude Opus 5, which supports forced tool use, the response carries one lookup.